The router in a travel company's Claude screening service switches on the payload's top-level `type`, and its default branch returns HTTP 400. The developer considers that the cautious way to handle events the code has never seen.

For an AI security server in Inference hooks (Claude Enterprise only), it is the wrong default. A frame, meaning a request body from Anthropic, may someday carry a new event type. The server cannot simply skip it as it would an unknown field, because the request still needs a verdict. An error status is a webhook failure, not a deny, and sustained failures trip the circuit breaker, which stops Anthropic from contacting the server and ends enforcement.

When the top-level `type` is unrecognized, the default branch should respond with HTTP 200 and an allow verdict:

```json
{
  "action": "allow"
}
```